**We're building a tutoring bot in TypeScript where one session can run all afternoon. Does the Claude API have anything server-side for a context that gets huge?**

Yes, the feature is called compaction, and it is in beta. With compaction enabled, the Claude API summarizes the earlier part of the conversation on the server once the input reaches the compaction trigger, which defaults to 150K tokens. The response then contains a `compaction` block.

Your code has one duty: send that block back on subsequent requests. In the TypeScript SDK you do this by appending all of `response.content` to the history as the assistant turn, since the reply text alone leaves the block out. Compaction works on Fable / Mythos 5/5.1/5.2, Opus 4.6+ and Sonnet 4.6+.